**How to stop a workflow run on Kubernetes (self-hosted Claude Managed Agents)**

A workflow run is the background execution of a script that an agent wrote to start many agents, part of the dynamic workflows beta. These steps end one on a Kubernetes deployment. Ending is final: the run can't be resumed afterward.

**1. Find the IDs.** List the open runs and note the session ID and the run ID:

```bash
kubectl -n cma-server exec deployment/cma-server -- /usr/local/bin/cma-server sched -config /etc/cma-server/config.yaml runs
```

When the server values file sets `earlierNames: true`, substitute the earlier object names in this command and in the ones below.

**2. End the run.** Repeat the command with `runs` replaced. For a single run:

```bash
kubectl -n cma-server exec deployment/cma-server -- /usr/local/bin/cma-server sched -config /etc/cma-server/config.yaml end-run <session-id> <run-id>
```

For every run that belongs to one session:

```bash
kubectl -n cma-server exec deployment/cma-server -- /usr/local/bin/cma-server sched -config /etc/cma-server/config.yaml end-run <session-id> --all
```

**3. Decide whether the session may start over.** `end-run` doesn't take workflows away from the session's agent, which remains able to launch a new run. An agent with the multiagent type `multiagent_20261001` has workflows unless its definition disables them, and it needs no request to start one. To rule out a new run in this session, first save the files you need, and then archive the session.